Listing files, deleting one, downloading one and fetching a file's metadata are the Claude Files API operations available to Go code in addition to uploading. In the Anthropic Go SDK (1.65.0 onward, no beta header), their method names are `List`, `Delete`, `Download` and `GetMetadata`. A developer finds them next to `Upload`, under `client.Files`.